An equity research associate, Hannah, needs to show how a listed retailer is valued relative to similar businesses. She wants the peers side by side in a spreadsheet, with both their operating figures and their valuation ratios.

This kind of work is called a comparable company analysis, or comps. The Model Builder plugin in the Claude marketplace includes a skill for it named `comps-analysis`. The plugin's listing says the skill builds "institutional-grade comparable company analyses", and that quality label is the listing's own claim. The analyses contain three things: operating metrics, valuation multiples and statistical benchmarking, delivered in Excel/spreadsheet format. Public company valuation is one of the uses listed for `comps-analysis`, which fits Hannah's retailer. She adds Model Builder to Claude and asks for a comps analysis of the company and its peers.